A sailing club's PHP race-report writer still runs on an Anthropic PHP SDK release from before 1.0.0. The volunteer who maintains it wants requests to Claude to use API version `2026-10-21` and asks which package version delivers that.

The answer is version 1.0.0, the first version of the Anthropic PHP SDK to use `2026-10-21`. Every request to the Claude API uses an API version, and this SDK sends the one that was current when its major version was released. Reaching `2026-10-21` is therefore a package upgrade:

```bash
composer require "anthropic-ai/sdk:^1.0"
```

Staying on an earlier release keeps the older API version. Anthropic provides a guide on migrating to API version `2026-10-21` that explains how to upgrade, and the volunteer should read it before changing the dependency.